An MCP server differs from a direct API call in who writes the tool definitions. The server, built on the Model Context Protocol (MCP), comes with tool schemas and functions already defined for an outside service. A developer who has an application built on Claude call the service's API directly must author those definitions personally, and MCP saves that implementation work.